**Briefing: the easiest-interpretation trap (math-olympiad, Pattern 60)**

*What it is.* "Easiest-interpretation trap" is Pattern 60 in verifier_patterns.md, a reference file in the math-olympiad plugin, the competition math solver published in anthropics/claude-plugins-official. The file collects checks that need reasoning only and no tools. This one concerns how the problem statement is read.

*The check.* Before solving, write down 2–3 readings of the problem statement, then flag whichever reading makes the problem trivial. The rationale is that olympiad problems often plant an easy misreading.

*The evidence cited.* The file reports 63 "technically correct" solutions, of which only 13 were "meaningfully correct". It attributes the gap to solving the easiest grammatically valid reading of a problem instead of the intended one.

*How to run it.* With the candidate readings written down, ask "under which reading is this a real problem?" The point value offers a test: when an interpretation turns a problem worth 7 points into a one-liner, that interpretation has probably been chosen wrongly. The word "probably" is the file's own, so the test is a warning sign and not a proof of misreading.

*What to write up.* The pattern directs the solver to solve the hard reading. The easy reading still has a place in the answer, but only as a remark.